# Troubleshooting: the tunnel doesn't trust the certificate on an Argo CD install with your own CA

**Applies to:** Claude Enterprise MCP tunnels that are deployed with Argo CD and use the **Your own CA** option. With that option, you create a certificate authority (CA) for the tunnel and give it to the stack's setup component through the `tunnel-ca` Secret.

**Problem:** After the first install, the running pods end up with a certificate that the tunnel doesn't trust.

**Possible cause:** The Application's values lack `setup.skip: true`. Without that value, later setup runs on Argo CD can give running pods an untrusted certificate.

**Prevention:** The `setup.skip` value changes between the two syncs of an install. Chart values belong under `helm.valuesObject` in the Application's `source` block.

1. For the install sync, check any values that you reused. If they contain `setup.skip: true`, switch it to `false`, and then sync.
2. Once that first sync is done, set the value to `true` and sync a second time. Continue when the pods are Ready.

```yaml
source:
  repoURL: oci://us-docker.pkg.dev/anthropic-public-registry/charts/tunnel
  path: .
  targetRevision: <chart-digest>
  helm:
    valuesObject:
      certificates:
        caSecret: tunnel-ca
      setup:
        skip: true
```

This excerpt uses the source form for Argo CD 3.1 or later and shows only the relevant values.

**While investigating:** Leave the install's Secrets in place. Keep `tunnel-connect`, and keep `tunnel-ca` for as long as the values name it. Keep `mcp-tunnel` too, because with your own CA or a setup token it stores the CA key that renews the server certificate. An install that names `tunnel-tls` keeps that Secret under the same rule as `tunnel-ca`.